**`MCP_ALLOW_DEFAULT_CONNECTION`**

`MCP_ALLOW_DEFAULT_CONNECTION` is an environment variable read by `mcpdo`, the experimental Model Context Protocol (MCP) client in `@modelcontextprotocol/inspector`. Set to `1`, it lets a command that has neither `@name` nor `--connection` use the most recently used connection, even when stdin is not a TTY.

```bash
MCP_ALLOW_DEFAULT_CONNECTION=1 mcpdo tools/list
```